Right after Claude Code updates on Windows, a launch failure can have different fixes depending on whether the executable survived. A missing executable has to be restored from its backup. If it is still there, the wording of the error decides: `'claude' is not recognized` calls for verifying PATH, while `Couldn't start C:\Users\you\.local\bin\claude.exe` carries its own fix in the message text. With either error, the first step is checking for `%USERPROFILE%\.local\bin\claude.exe`.